Batch work on prospects in the Zoom Auto Dialer API uses two differently shaped paths. Updating several prospects at once is `PATCH /dialer/call-lists/{callListId}/prospects`, with no `/batch` at the end. Adding several prospects at once needs the suffix: `POST /dialer/call-lists/{callListId}/prospects/batch`. In the Zoom plugin's Auto Dialer reference for Claude, that batch-creation operation carries the ID `CreateProspects`.